An in-house lawyer is about to send a redline to a supplier and notices that his review from Anthropic's commercial-legal plugin (claude-for-legal repository) starts with a capitalized banner. He asks whether it should go out.

The banner is the work-product header, which the plugin's practice profile prepends to every analysis, memo, review or assessment. For lawyers and legal professionals it reads:

```
PRIVILEGED & CONFIDENTIAL — ATTORNEY WORK PRODUCT — PREPARED AT THE DIRECTION OF COUNSEL
```

For non-lawyers it reads:

```
RESEARCH NOTES — NOT LEGAL ADVICE — REVIEW WITH A LICENSED ATTORNEY, SOLICITOR, BARRISTER, OR OTHER AUTHORISED LEGAL PROFESSIONAL IN YOUR JURISDICTION BEFORE ACTING
```

The profile says to remove the header from externally facing deliverables, such as counterparty-facing redlines and stakeholder summaries forwarded outside legal, so his redline should go without it. It also says to confirm the correct marking for the jurisdiction and matter.